**Q: What does Athena Intelligence actually do, and who buys it?**

Athena Intelligence is a startup whose product combines two things: an AI-native workspace and an autonomous agent. Together they take on the repetitive, time-intensive parts of knowledge work. Its customers include Fortune 500 enterprises, law firms, financial services organizations, healthcare systems and government agencies. The company's founder and CEO is Brendon Geils. Anthropic features Athena in a customer case study for the Claude Platform, which describes how Athena's regulated-industry customers use the product for tasks such as analyst workflows, executive briefings and legal memos.